A used-car dealership's pricing assistant has Claude write a script that combines the lot's own stock lookup with a tool that Anthropic runs. The developer wonders whether the two kinds can be mixed, and why Claude later can't quote a mileage figure that the lookup certainly returned.

In programmatic tool calling on the Claude API, the script may call client-side tools (executed by the developer's application) as well as server-side tools (executed on Anthropic infrastructure). At each call, the code execution container pauses, the tool is executed, and the result is handed to the running code.

That also explains the missing mileage. Individual tool results go to the script and never enter Claude's context. Claude receives only the script's final output, so a value that Claude should discuss has to be part of that output.